# `anthropic.model_request` and API tool spans

`anthropic.model_request` is the OpenTelemetry span that the Claude API adds for each model request made while handling a Messages API request that creates a message. It appears under that request's API span. Beside it, the API adds a tool span for every use of a server tool or an MCP connector tool that the API runs. A web search, for instance, shows up as `anthropic.tool_use web_search`.